An on-call engineer notices that a meeting bot fails whenever it shows up at the scheduled minute and the account manager it represents is running late. He wants a way to tell this failure apart from the others in the logs.

The bot uses a Zoom OBF (On-Behalf-Of) token, a credential tied to a specific user who must be present in the meeting. The bot-authentication reference in the partner-built Zoom plugin for Claude says that Zoom Meeting SDK v6.6.10 and later return a specific error code when the bot tries to join before that authorizing user is in the meeting: `MEETING_FAIL_AUTHORIZED_USER_NOT_INMEETING`. The reference's example checks for it on the caught error:

```javascript
if (error.code === 'MEETING_FAIL_AUTHORIZED_USER_NOT_INMEETING') {
  // user not in meeting yet
}
```

He should confirm that the bot runs v6.6.10 or newer before relying on the code.